Every model in the chosen Microsoft Foundry resource is callable by the scan job's role, so the choice of resource sets the job's reach. The resource and project need a region that serves Claude, such as East US 2, and the portal can pick its own name and region, so both should be verified. API keys that nothing else uses should be switched off through `disableLocalAuth`. These points open the Foundry setup for the Claude Security plugin's GitHub Action.